**Is Claude Security GitHub.com only? We have a GitHub Enterprise Server instance and a few repos on GitLab.**

Both of those can be scanned, with different setup. For GitHub Enterprise Server (GHES), the Claude GitHub App has to be installed on your GHES instance, and that instance must already be connected to Claude Code in the cloud. For repositories on other Git providers, GitLab and BitBucket being examples, you need two things: the repository's address and an auth token, which you create for the repositories you plan to add. Claude Security is the vulnerability-scanning feature in Claude.ai, in beta for Claude Enterprise accounts.